Get Skill and Delete Skill are the two endpoints in the Claude API's beta Skills API that act on one skill as a whole. They share the path `/v1/skills/{skill_id}`, where `{skill_id}` stands for the identifier of the skill. A GET on that path retrieves the skill, and a DELETE on it removes the skill.

```
GET    /v1/skills/{skill_id}
DELETE /v1/skills/{skill_id}
```